Before approving a wider rollout, Olu, a security lead at a telehealth company on Claude Enterprise, has two questions about the pilot laptop: are outside accounts really shut out, and has session text really stopped reaching the logs? The pilot prepares Cowork (local mode) for the HIPAA configuration.

Each question maps to a key in the Claude Desktop policy, the settings that a device management tool installs on macOS or Windows. Olu first quits and reopens Claude Desktop. To check `forceLoginOrgUUID`, he signs in with an account that isn't in his organization, and Claude Desktop should show "This account is not approved by your enterprise admin". To check `otlpContentCapture`, he runs a Cowork task and reads the events that the Cowork monitoring collector receives. They should contain no prompt text, model responses or tool inputs.